**Q: Experienced dev, quick check: when implementing `str_replace` for Claude's text editor tool, should I strip or normalize indentation in `old_str` before searching?**

No. In the text editor tool (`str_replace_based_edit_tool`), `old_str` must match the file's text exactly, and that includes whitespace and indentation. The command exists for precise edits: it names a file in `path`, the text to find in `old_str`, and its replacement in `new_str`.

```json
{
  "command": "str_replace",
  "path": "primes.py",
  "old_str": "    for num in range(2, limit + 1)",
  "new_str": "    for num in range(2, limit + 1):"
}
```

The four leading spaces above are part of the string to be matched. If the file indented that line with a tab instead, this `old_str` would not be an exact match. Search for the string as Claude sent it.